**Per-case table on a custom hillclimb page: one table per variant?**

*Claude Platform eval hillclimb, custom HTML page beyond `report.html`. I assumed each variant gets its own table of cases. Right?*

No, build a single table with one row per eval case. Across that row, put the score from every variant (each version of the app you tried) side by side, and mark where a score rose or fell. The table should either be sortable or be grouped by `tags[0]`, the first tag on each case, with a mean shown for each group. This table sits after the variant rows, since the page runs variants first and cases second.